`REPORT_TOOL` defines `report_findings`, the custom tool with which a subagent (a parallel agent assigned one subtask) finishes in Anthropic's Python orchestration mode example for the Claude API on `claude-opus-5-6`. The subagent calls it exactly once, when investigation is done, and the call ends its task. Two inputs are required. `summary` is two or three sentences of synthesis. `findings` is an array whose objects each need `claim`, `evidence` and `severity`.

```python
"claim": {
    "type": "string",
    "description": "The finding, one sentence",
},
"evidence": {
    "type": "string",
    "description": "How it was verified (file, line, or command output)",
},
"severity": {
    "type": "string",
    "enum": ["high", "medium", "low", "info"],
},
```